Two features sit on the roadmap of a veterinary clinic's software vendor. The first is a front-desk chat in which the vendor's own code decides what happens after every reply from Claude. The second is an overnight job that works through a backlog of appointment notes while nobody watches.

Anthropic offers two ways to build with Claude, and each feature matches one of them. The Messages API gives direct model prompting access and is best for custom agent loops and fine-grained control, which describes the front-desk chat. Claude Managed Agents is a pre-built, configurable agent harness that runs in managed infrastructure. It is best for long-running tasks and asynchronous work, which describes the overnight job. For the chat, the developers write the loop themselves around Messages API requests. For the backlog, they configure the harness that already exists.